Four error checks and two closes are involved in writing a Claude-generated file to local disk from Go. The checked calls are the download, `os.Create`, `io.Copy` and `out.Close()`, and the closes are `file.Body.Close()` and `out.Close()`. The body exists because the Anthropic Go SDK's `client.Files.Download` hands back an `*http.Response`.

```go
func save(ctx context.Context, id string) error {
    file, err := client.Files.Download(ctx, id, anthropic.FileDownloadParams{})
    if err != nil {
        return err
    }
    defer file.Body.Close()
    out, err := os.Create(id)
    if err != nil {
        return err
    }
    if _, err := io.Copy(out, file.Body); err != nil {
        out.Close()
        return err
    }
    return out.Close()
}
```